A federation issuer (`fdis_...`) registers an OIDC identity provider for Workload Identity Federation (WIF) on Claude Platform. OAuth callers of the Admin API cannot update an issuer if it backs a rule whose `oauth_scope` is something other than `workspace:developer` or `workspace:inference`, for instance `org:admin` or `workspace:manage_tunnels`. Consider giving the bootstrap rule, the one that lets a workload manage WIF, an issuer of its own. The issuers behind workspace-scoped rules then remain updatable through the API.